**Halfway through an agent run I want Claude to follow different instructions. Do I just overwrite the system prompt on the SDK tool runner?**

Append new instructions and leave the original prompt alone. On models that support mid-conversation system messages and tool changes, the procedure has two parts: take over the runner's message history, meaning your code manages what gets appended, and then add a system message after that turn's tool results.

Overwriting is risky because the tool runner (the beta loop helper in Anthropic's SDKs) has already sent that prompt. It uses a message thread by default where threads are available, and a thread doesn't allow system prompt edits. On models with preserved thinking, such an edit also invalidates later thinking blocks, and the next request can get a 400 error.